The post-quantum cryptography (PQC) migration is the seventh project in Anthropic's "Seven security projects for defenders to start now" (December 18, 2026), and author Michael Moore says it depends on the other projects in the article. He names three things that make the migration shorter: a good inventory, automated certificate and key rotation, and a fast, safe path to production.